**Two ways to fill a form in the view-pdf skill, compared**

Form filling in the view-pdf skill, part of the pdf-viewer plugin in Anthropic's anthropics/knowledge-work-plugins repository, follows one of two routes depending on the form.

| | Upfront prompt | Step-by-step visual workflow |
|---|---|---|
| Suited to | Simple, well-labeled forms | Forms that may have cryptic or unnamed fields |
| First move | `display_pdf` with `elicit_form_inputs: true` | `display_pdf`, then inspection of the returned `formFields` |
| Source of values | The user is prompted before display | Claude asks using visual labels or infers from context |

The upfront route replaces the longer sequence with a prompt to the user at the start. The visual route handles forms whose labels are printed on the page rather than held in field metadata. When a field is named something like `Text1` or `Field_7`, the skill tells Claude to capture the pages with `get_screenshot` and match each field's bounding box to the label printed there. Values then go in through the `fill_form` action of the `interact` tool, which fills named fields:

```
fields: [{name, value}, ...]
```

Another `get_screenshot` shows the result, and the user confirms it or edits directly in the viewer. The skill contrasts this live visual feedback with headless form tools.

The `interact` tool also offers actions for moving around an open document. `navigate` goes to a page, and `zoom` sets a scale in the range 0.5–3.0. `search` and `find` each take a query, with `find` being the silent one, and `search_navigate` takes a matchIndex.